For a bike-share maintenance assistant, a developer generated his own certificate authority and now has two files on his laptop, a certificate and a private key. He needs Anthropic to trust the proxy in front of his private MCP server and wonders what to upload.

Only the CA certificate goes in. MCP tunnels, in research preview on Claude Platform, have Anthropic verify inner TLS to the proxy against CA certificates registered on the tunnel. In the Claude Console:

1. Open the tunnel's detail page, scroll to **Certificates**, and click **Add certificate**.
2. Use **Choose file** to pick a `.pem`, `.crt` or `.cer` file, drag the file onto the text area, or paste the PEM block. The file must be 8 kB or smaller.
3. Click **Add certificate**.

The fingerprint and expiry appear in the list, and the slot count increments. Private-key material is rejected, as is anything other than a BEGIN CERTIFICATE block.